A solo developer named Tunde is signing up for the Claude API to build a recipe-planning app. He has heard that there is a data processing agreement to sign, and he has drafted an email asking Anthropic to send a copy for his signature.

For Anthropic's commercial products, which include the Claude API and Claude for Work, acceptance works through the Commercial Terms of Service. The Data Processing Addendum (DPA) is built into those terms automatically, so when Tunde accepts Anthropic's Commercial Terms of Service, he accepts the DPA in the same step.

One exception matters if his setup changes. Should he reach Claude through a third-party platform or service provider, that use of Claude falls under the terms of service of the third-party platform.